# Self-test: MCP servers and tool results in Claude Managed Agents

These exercises cover MCP (Model Context Protocol) tools and vaults, the credential stores that Anthropic manages for Managed Agents sessions.

**1. An MCP tool returns 60,000 characters, and `grep` returns 140,000. Which result is offloaded?**

Only the `grep` result. Output is written to a sandbox file once it exceeds 100,000 characters, which is roughly 25,000 tokens. The limit counts characters, covers built-in agent tools and MCP tools alike, and needs no configuration.

**2. What does the agent receive for the offloaded result?**

It gets a truncated preview and the path of the file. The `read` tool opens the full content.

**3. A script already calls Notion's REST API with an `ntn_` integration token. Can that token serve as the vault credential for `mcp.notion.com`?**

No. The REST API and the hosted MCP server use different auth systems. Hosted servers such as `mcp.notion.com` and `mcp.linear.app` typically require OAuth bearer tokens rather than the service's native API keys.

**4. A vault can hold `mcp_oauth` or `static_bearer` credentials for an MCP server. Which type has its tokens renewed automatically?**

The `mcp_oauth` type. Renewal uses the standard OAuth 2.0 `refresh_token` grant.

**5. MCP authentication failed in a session because the vault credential was invalid. When does the session try again?**

The retry comes at the session's next transition from `session.status_idle` to `session.status_running`.